**Design note: Claude Code telemetry through the Enterprise Admin Console's collector**

*Context.* An organization sets its OpenTelemetry collector under **OTLP endpoint** in the Enterprise Admin Console and chooses gRPC there. The collector requires mutual TLS (mTLS) and has a private certificate authority (CA). Developers use Claude Code in terminals, in the desktop app, and in cloud sessions.

*Decision 1: use the HTTP certificate variables.* For sessions that export to the console's collector, the protocol chosen in the console doesn't change which mTLS variables apply. They use the set that `http/protobuf` and `http/json` use: `CLAUDE_CODE_CLIENT_CERT` and `CLAUDE_CODE_CLIENT_KEY`, plus the optional `CLAUDE_CODE_CLIENT_KEY_PASSPHRASE`. The CA is trusted with `NODE_EXTRA_CA_CERTS`. Setting `OTEL_EXPORTER_OTLP_CERTIFICATE` or the other gRPC certificate variables was rejected, since Claude Code ignores them for this collector.

*Decision 2: opt in to three attributes.* `app.version`, `app.entrypoint`, and the `vcs.*` repository identity attributes are absent from metrics and events by default. Each has a switch that must be `true`, and the repository switch requires Claude Code v2.1.269 or later.

*Decision 3: enable host attributes in managed settings.* `OTEL_RESOURCE_INCLUDE_HOST` (v2.1.326 or later) adds `host.name` and `host.id`. A shell profile is unsuitable because a local session started by the desktop app doesn't take this variable from it; managed or user settings do work.

```json
{
  "env": {
    "OTEL_METRICS_INCLUDE_VERSION": "true",
    "OTEL_METRICS_INCLUDE_ENTRYPOINT": "true",
    "OTEL_METRICS_INCLUDE_REPOSITORY": "true",
    "OTEL_RESOURCE_INCLUDE_HOST": "1"
  }
}
```

*Known gaps.* Desktop SSH sessions need `OTEL_RESOURCE_INCLUDE_HOST` on the remote machine. Cloud sessions in an Anthropic-hosted environment carry neither host attribute.